**Version thresholds that affect repairing a move in Claude Desktop on 3P**

Claude Desktop on third-party (3P) can move a user's data between devices through an export, a zip file created on the old device and imported on the new one. When data is missing afterward, the app version often explains why and determines the repair.

*6.6395.0.* Exports from earlier versions can omit the attached or output files of chats and tasks. Recovery begins by updating both devices to 6.6395.0 or later and exporting again on the old device, with a date range that covers the incomplete sessions. Should the last screen of that export list items the user needs, the user goes no further until that export problem is solved.

*6.28899.2.* An export made before this version can drop some of a project's files or folders. The repair differs according to whether the user merged the project into another project.

*7.37095.0.* An export from an earlier version skips any Code session that the import wizard or the automatic copy added, unless the user later sent a message in it. The export's last screen doesn't list the skipped session. The user updates the old device to 7.37095.0 or later, exports with a range covering the session, and imports the result.

*20.24353.0.* This version changes **Remove**, the irreversible button under **Import history** that deletes an earlier import's sessions, projects, designs, and decks. From 20.24353.0 on, a project's memory notes are deleted with the project, so notes missing from the new export file are lost, and a project in which the user started a session is kept. Before it, such a session ends up belonging to no project, and the notes remain on the computer, hidden from the app but restorable by an administrator.